**Claude Code 2.1.38**

Claude Code 2.1.38 lists two changes in its changelog. The first improved heredoc delimiter parsing, with the aim of preventing command smuggling. The second blocked writes to the `.claude/skills` directory; this block is stated for sandbox mode. Claude Code is Anthropic's agentic coding tool that runs in the terminal.